**Q: Can a Claude Managed Agents deployment run every weekday morning by itself? And can I see when it's going to fire next?**

Yes to both. A deployment in Claude Managed Agents (beta) has an optional `schedule`, which can be a cron schedule made of a cron expression and a timezone. The expression `0 9 * * 1-5` covers weekday mornings. When the Claude API returns the deployment, the schedule also reports `last_run_at` and an array of future timestamps, `upcoming_runs_at`:

```json
"schedule": {
  "expression": "0 9 * * 1-5",
  "timezone": "America/Los_Angeles",
  "type": "cron",
  "last_run_at": "2026-03-16T16:00:09Z",
  "upcoming_runs_at": [
    "2026-03-17T16:00:00Z",
    "2026-03-18T16:00:00Z"
  ]
}
```

These timestamps end in `Z` (UTC), which is why 9:00 in Los Angeles appears as 16:00.